**Getting 404 when I DELETE a plugin installation setting. Plugin ID is correct. Why?**

The Remove Plugin Installation Setting endpoint of the Claude Plugins API (`DELETE /v1/organizations/plugins/{plugin_id}/installation_settings/{target}`, for Claude Enterprise organizations without HIPAA readiness enabled) returns 404 in two cases that apply even with a valid ID.

First, the target may hold no setting of its own. A Plugin that already inherits its marketplace's default has no `organization` setting, so removing `organization` gives 404. The same goes for an RBAC Group with no setting for that Plugin.

Second, the Plugin may be member-owned. The endpoint removes settings only for organization-owned Plugins, and a member-owned one returns 404.

If your request was a repeat after a `503` with `x-should-retry: true`, the 404 means the setting is already gone.